**Duplicate YUV conversion in the Zoom Video SDK C# samples**

Duplicate YUV conversion is an issue that the Zoom plugin's "UI Integration Guide for Zoom Video SDK Windows" reports in two samples. In the WinForms sample it occupies lines 369-443 and is rated info severity. In the WPF sample it occupies lines 406-480 and is rated low severity. The review gives the same recommendation for both: remove the code, because the C++/CLI wrapper that sits between the C# app and the native SDK already handles YUV conversion.